**Calling computer use through the standard SDK client**

Code that reaches Claude's computer use tool through the SDK's beta namespace, passing `computer-use-2025-11-24` or `computer-use-2025-01-24`, is written for the earlier tool versions. After an upgrade, that `anthropic-beta` value goes away. Delete `.addBeta()` in Java, `.add_beta()` in Rust, `Betas` in Go or C#, and `betas` in the other SDKs, and send the Messages API request from the standard client. The tool type that works this way, with no computer use beta header, is `computer_toolset_20260801`.